A product counsel newly installing Anthropic's product-legal plugin worries that the model behind it may know the law only as it stood at training time. She asks whether anything in the plugin points to where the law has probably shifted since.

The plugin, part of the claude-for-legal GitHub repository, ships a reference file for this: `references/currency-watch.md`, titled "Product Legal Currency Watch". It lists the areas of product and consumer protection law most likely to have changed since model training, under four headings: children's online safety, platform and intermediary liability, FTC §5 and dark patterns, and AI transparency and synthetic content. Its last-verified date is 2026-05-10, and the file calls itself current as of May 2026. She can read those four headings as the places where a launch review needs the closest checking.